**Reach of an error result (Claude Managed Agents, beta)**

An error `user.custom_tool_result`, one with `is_error` set to `true`, affects a single script in a session with async tools: the one that made the call. That script gets the error while the agent's other scripts continue. Ending the call doesn't prevent a new one, because the agent might call the same tool again. Build the tool so that a repeated call is safe.